# Reading the response from the Claude API token endpoint

An AWS workload that uses Workload Identity Federation (WIF) obtains a JWT signed by AWS from STS and trades it for a Claude API access token at `https://api.anthropic.com/v1/oauth/token`. This passage describes what goes in and how to interpret what comes back.

## The request

The body is JSON with six fields:

```json
{
  "grant_type": "urn:ietf:params:oauth:grant-type:jwt-bearer",
  "assertion": "$JWT",
  "federation_rule_id": "fdrl_...",
  "organization_id": "00000000-0000-0000-0000-000000000000",
  "service_account_id": "svac_...",
  "workspace_id": "wrkspc_..."
}
```

`grant_type` declares a JWT bearer grant, and `assertion` holds the token from STS, written here as `$JWT`. The other four fields identify the federation rule, organization, service account and workspace on the Anthropic side.

## An accepted token

Two values mark success. One is `access_token`, recognizable by its `sk-ant-oat01-` prefix. The other is `expires_in`, which is expressed in seconds.

## A rejected token

A failed exchange can come back as status `401` with error type `authentication_error` and the message `Authentication failed`. That reply is opaque: rereading it will not reveal which check the token failed. The explanation, called the deny reason, is recorded in the Claude Console on the authentication history page at `https://platform.claude.com/keys/workload-identity?tab=history`.

## The usual AWS-side cause

Among causes on the AWS side, a mismatch in the `iss` (issuer) claim is the most common. Every AWS account has its own STS issuer URL, shaped like `https://<uuid>.tokens.sts.global.api.aws`, and the `issuer_url` registered on the Anthropic federation issuer has to equal it exactly. A URL copied from a different AWS account would therefore not match.